A wedding photographer's gallery-sorting service finds its notification endpoint switched off one morning. The developer is ready to delete it and register a fresh one, without knowing what went wrong.

Claude Managed Agents records the cause in the webhook endpoint's `disabled_reason`, which names one of three auto-disable triggers:

- `auto-disabled: endpoint URL returned a redirect (3xx)`, set immediately because redirects are never followed.
- `auto-disabled: endpoint URL resolved to an invalid address`, set immediately when the URL resolved to a non-public IP at connect time.
- `auto-disabled after sustained delivery failures`, set after continuous failure over a sustained period.

All three are reversible from the Console, where endpoints are managed under Manage -> Webhooks, so no replacement is needed. The developer reads the reason, repairs the cause, and re-enables the endpoint. Events emitted during the disabled period are not replayed, so the service should list or fetch its sessions to catch up.